# Design note: outcomes a Claude streaming feature must handle

This note covers an app that streams replies from the Claude Platform Messages API with the Anthropic Python SDK and saves the text in `partial` as it arrives.

**Dependency.** Version 1.0 and later of the SDK install `httpx2`. A project on an earlier version uses `httpx` in its place.

**Errors during the stream.** The streaming block sits inside `try`. In the code, `client` is an `anthropic.Anthropic()` instance and `...` stands for `model`, `max_tokens` and `messages`.

```python
partial = ""

try:
    with client.messages.stream(...) as stream:
        for text in stream.text_stream:
            partial += text
except (anthropic.APIError, httpx2.TransportError) as error:
    print(f"\n[interrupted: {error}]")
```

A dropped connection surfaces as `httpx2.TransportError`. An error event, or a request that fails before streaming begins, surfaces as `anthropic.APIError`.

**Endings without an error.** The reply's `stop_reason`, which says why Claude stopped, decides the next step. For `end_turn`, the reply is finished. For `max_tokens`, the length limit was reached and the reply is incomplete. For `refusal`, Claude declined, so the app throws the text away and removes it from the screen. For `None`, the stream ended early and the app takes the interruption path.

**Interruption path.** The app keeps `partial` and makes a new request containing two user messages: first the original question, then the saved text with a request that Claude continue. It streams the remainder and combines both texts into a single reply.

**Joining rule.** No fixed separator works in every case. A break between words calls for a space, while a break inside a word calls for none, since a space there would split the word in two.